**Questions and answers after moving an app to a newer Claude model**

These questions come up when a Claude API application moves from an earlier model to one of Claude's latest models.

*Why do the replies sound different?* The latest models communicate more concisely and naturally than earlier ones. Their progress reports state facts and skip the self-congratulation, their wording is a little more fluent and colloquial, and they may leave out a detailed summary when nobody asked for one. Individual models can depart from this pattern, so check the prompting guide for the model you call.

*Where did the recap after each tool call go?* A recent model may finish a tool call and move straight to the next action. To see more of its work, add this line:

```text
After completing a task that involves tool use, provide a quick summary of the work you've done.
```

*Our Claude Opus 5 answers are long. Will a lower effort setting help?* Not dependably. Claude Opus 5 can write long user-facing responses by default, and reducing effort does not reliably cut them. Ask for conciseness in the prompt.

*Why do formulas contain backslashes and dollar signs?* That is LaTeX, a markup notation for math, and the latest models use it by default for equations, expressions and technical explanations. Tell Claude to write plain text only, without LaTeX, MathJax or markup such as \( \), $ or \frac{}{}, and to use "/" to divide, "*" to multiply and "^" for exponents.

*How do we make Claude write the right model string into LLM-powered apps?* Supply the name together with the exact model ID:

```text
When an LLM is needed, please default to Claude Opus 5.6 unless the user requests
otherwise. The exact model string for Claude Opus 5.6 is claude-opus-5-6.
```